In the HR sources checklist of the internal-investigation skill, part of the employment-legal plugin in Anthropic's claude-for-legal repository, two items are tied to the date of the alleged conduct. Item 8 asks for the relevant policies in the version then in effect, and item 9 asks for the org chart and reporting relationships as of that time.

```yaml
  - id: 8
    source: "Relevant policies — harassment, code of conduct, reporting
             procedures (version in effect at time of alleged conduct)"
    status: open
    notes: ""
  - id: 9
    source: "Org chart and reporting relationships at time of alleged conduct"
    status: open
    notes: ""
```